**Evaluation criteria**

Evaluation criteria define what a good output looks like, and they need to be clear before any grader (the component that scores model output) is implemented. Claude Academy's Claude with Amazon Bedrock course gives three example criteria for a code generation prompt:

- **Format**: the response returns only Python, JSON or regex, without explanation.
- **Valid Syntax**: the produced code has valid syntax.
- **Task Following**: the response directly addresses the user's task with accurate code.